**Q: I figured we could dress up our Claude for Legal dashboards with brand colors, a web font and some animated bars. The template leaves styling open, doesn't it?**

It doesn't. Under the heading "Keep it boring," the dashboard template in Anthropic's claude-for-legal repository limits the palette to red, orange, yellow and green for severity, gray for neutral, and blue for status, followed by "Nothing else." It also bans animations, frameworks and external fonts, giving this reason: "A dashboard that breaks offline is a dashboard that breaks." So animated bars and an external web font are both out, and brand colors outside that palette are excluded too.